Marcus is reviewing a teammate's pull request that narrows an Anthropic workspace's permitted inference regions to the US alone. He asks what happens to requests that don't name a region, and whether the fallback setting has to change too.

That fallback is `data_residency.default_inference_geo` on the `anthropic_beta_workspace` resource in the Anthropic Terraform provider. It is the inference geo applied when requests omit the parameter. Its available values are "global" and "us", and it defaults to 'global' if omitted. It must be a member of `allowed_inference_geos` unless that argument is `"unrestricted"`. With a list containing only "us", the default has to be "us" as well:

```terraform
data_residency = {
  allowed_inference_geos = ["us"]
  default_inference_geo  = "us"
}
```

If someone later removes `default_inference_geo` from the configuration, the workspace keeps its current value.